**Finance wants a per-ticket cost for our Claude routing pilot. Where in the API response does that information live?**

Look at the usage statistics on the returned message. In Anthropic's Python evaluation example for ticket routing, one line after the `client.messages.create` call captures them:

```python
usage = message.usage
```

This value reports how many input and output tokens the Claude API call used. It gives token counts, and you calculate cost per classification from them. The evaluation function passes it back with the other results through `return summary, intent, correct, usage`, so every test ticket has its own usage record. The example reads `message.usage` before checking for a refusal and returns it for declined requests too, because some refusals are billed.